**Where MCP's icon design came from**

Client user interfaces differ in what they need from an icon, so the Model Context Protocol (MCP) icon design allows several sizes, for example `48x48` and `96x96`, plus `any` for vector formats. Earlier work on web manifests served as its foundation. The changes had been split between PR #417 and PR #862, and they were consolidated into one enhancement in SEP-973, the proposal created on 2025-07-15.